Claude Tag, which brings Claude into a team's channels and threads, keeps notes about how a channel works. Everyone in the channel contributes to them, because each person's saved corrections add to the notes. This is one reason to keep work in the channel it belongs to: what Claude learns there helps all of the channel's members.